Fatima asks Claude Code quick questions all day while maintaining a library's catalog search: which file sets the timeout, whether the fix went in. She skims past introductions and summaries to find the one line she wanted.

The Concise output style is meant for when default responses run longer than you want. An output style is a set of instructions applied to every response in a session. Under Concise, the first sentence states what happened or what the answer is. Claude leaves out the lead-in, the step-by-step narration, and the closing recap, and answers a simple question in one to three sentences. The engineering work stays as thorough as in the Default style, and requested explanations and safety-relevant content keep their full length.

On Claude Code v2.1.269 or later she can switch with:

```text
/output-style concise
```